**Some users enable my plugin from their claude.ai account instead of a marketplace. My manifest has a dependency that names a marketplace. How can that ever be satisfied for them?**

When a user turns your plugin on for their claude.ai account, Claude Code loads it as `<name>@synced`, with no marketplace attached. For that copy, a dependency entry naming a marketplace, such as `"secrets-vault@your-marketplace"`, counts as met in either of two cases:

- The user installed the dependency from the marketplace your entry names, and it's enabled.
- The user enabled a claude.ai plugin with the same name from their claude.ai account.

One of the two is enough, so these users don't have to go through the marketplace if the same-named plugin is on in claude.ai.